When one subject returns again and again and you'd like it out of your main thread, give it a space of its own. That subject might be a single client or a business area like sales, staffing, or events. Claude Duet, the proactive agent in research preview, calls these spaces channels. Splitting topics this way doesn't split the memory, which channels share, and a new user can begin without creating any.